Suppose a call that adds a secret to a Claude Tag Bundle times out or fails with a 5xx status, leaving it unclear whether the secret was saved. Resending the same request is allowed, and when the earlier attempt did store the credential, the retry comes back with HTTP status 409. This retry behavior is part of Create Bundle Credential, a beta endpoint of the Claude API.